Amara administers the cloud setup for a publishing house that uses Claude on Google Cloud (Anthropic managed). A teammate hands her a usage-reporting snippet aimed at `api.anthropic.com` and asks which address applies to their setup.

The snippet calls Get Messages Usage Report, the legacy endpoint that aggregates an organization's Messages API usage into time buckets. On Google Cloud (Anthropic managed), the host is `claude.googleapis.com` and the full URL is:

```
https://claude.googleapis.com/v1/projects/$ANTHROPIC_GOOGLE_CLOUD_PROJECT/locations/global/claudeOrganization/invoke/v1/organizations/usage_report/messages
```

Two things sit in the path itself: the Google Cloud project, supplied here through `$ANTHROPIC_GOOGLE_CLOUD_PROJECT`, and the location, `global`. After `claudeOrganization/invoke` comes the familiar route, `/v1/organizations/usage_report/messages`. Amara sets the project variable and swaps in this URL. She also tells her teammate that the endpoint is part of the legacy Usage and Cost API, and that new integrations should use `GET /v1/organizations/analytics/usage`.